Reading the usage of a request that continues a paused turn means separating finished blocks from the unfinished one. With prompt caching, finished blocks that lie up to a cache breakpoint are recorded as cache writes or cache reads. The block still in progress at the pause is recorded under `input_tokens`. This split describes a resuming request in Resumable Messages, a Claude API feature in beta.